**MCP controls missing from Claude for Desktop**

When Claude for Desktop displays no Model Context Protocol (MCP) interface elements, three points are worth checking. The elements stay hidden until one or more servers are configured properly. The app should be running its latest version. A restart is also required once the configuration file has been saved. Servers belong in `claude_desktop_config.json`, each as a named entry inside the `mcpServers` key.